**Q: What formatting rules does report-builder follow in its spreadsheets?**

The output template for the report-builder skill, in Anthropic's small-business plugin, lists five rules for making the XLSX workbook usable:

- The header row is bold and frozen.
- Currency is formatted as currency and percentages as percentages, rather than as raw floats (unformatted decimal numbers).
- Deltas, the changes against a comparison figure, get their own column and are kept out of the value cell.
- Negative numbers appear in parentheses or in red, consistently.
- Each tab has a footer row naming the data source and the pull timestamp.

For negatives, the template allows either style and asks for consistency.